An allow in a session's events doesn't prove that your user gave it. In Claude Managed Agents (beta), a script with access to an API key, a Claude API access token or a self-hosted worker's cloud credentials can send its own `user.tool_confirmation`, and the TypeScript reference custom tool loop takes the first one processed. If such access can't be blocked, keep your own record: save the user's decision before it is sent, then check it before executing the tool. Apply this check to calls whose permission is `ask`.